# Runbook: an `ant` command returns something you did not expect

This runbook covers `ant`, the Claude API's command-line tool. Work through the steps in order, since the early ones need no request to the API.

**1. Confirm the command's shape.** Commands follow a `resource action` pattern, and nested resources use colons. `ant --help` prints the resources available locally. Putting `--help` after a subcommand lists that subcommand's flags and parameters:

```bash
ant --help
ant messages create --help
```

**2. Confirm what the endpoint accepts and returns.** The Claude API reference documents each API resource the CLI exposes. Compare your input against its endpoint-specific parameters and request fields, and compare the result against its response schema.

**3. Capture the real exchange.** Run the same command again with `--debug`. The flag is global, so it makes no difference whether the command concerns models, messages, files or a beta resource such as sessions:

```bash
ant --debug models list
```

The CLI prints the exact request and the exact response, headers and body for both. API keys are redacted in that output.

**4. Look at the correct stream.** The trace is written to stderr and is absent from standard output. To keep it for later, redirect stderr:

```bash
ant --debug models list 2> trace.txt
```

**5. Compare.** Read the request in the trace against the fields from step 2. A difference there means that the flags or the stdin document need another look. If the request is what you meant to send, read the response headers and body next.